**A mentoring conversation: from a Java tool runner to Managed Agents**

A junior developer shows a colleague this Java code, which uses the beta tool runner with the Messages API. Here `calculateSum` is a tool defined elsewhere in the project with the SDK helpers.

```java
AnthropicClient client = AnthropicOkHttpClient.fromEnv();

BetaToolRunner runner = client.beta()
    .messages()
    .toolRunner(MessageCreateParams.builder()
        .model(Model.CLAUDE_OPUS_5_6)
        .maxTokens(1024)
        .addUserMessage("What is 15 + 27?")
        .addTool(calculateSum)
        .build());
```

**Junior:** We want to try Managed Agents next. Does this runner come along?

**Senior:** Managed Agents uses a different helper, called a session tool runner, which is also in beta. Three SDKs have one: Go, Python and TypeScript. Java is not among them, even though it has the runner you are using here.

**Junior:** How is it different? Mine keeps the conversation going until the work is done.

**Senior:** Yours handles the agentic loop: requests, responses and conversation state. Under Managed Agents the session takes on the agent loop itself. When the session makes a custom tool call, the session tool runner runs your tool, and that is the extent of its role.

**Junior:** So if we write that part in Go, where can it run?

**Senior:** On the Claude API or Claude Platform on AWS, with any model.

**Junior:** What should I improve in the meantime?

**Senior:** Look at how `calculateSum` is defined. A tool definition for Claude involves three concerns. You specify a schema, you write a description that works well, and you control when Claude calls the tool.